**Can I turn on Enterprise Frontier Safeguards for one model or one endpoint in a workspace?**

No. On Claude Platform, Enterprise Frontier Safeguards (EFS) is scoped to the workspace as a whole. EFS is a beta offering that gives eligible organizations Zero Data Retention (ZDR) with Claude's most capable models, with Sealed Safety Data (encrypted prompts, responses, and model reasoning) written to a bucket that the organization owns.

After EFS has taken effect for a workspace, each Messages API request sent through that workspace falls under it, whichever model the request names. Data that platform features keep for their own use, such as Files API uploads or Batch API results, stays outside EFS coverage. If only part of your traffic should be on EFS, split that traffic across separate workspaces.